**Managed Agents Outcomes: which event tells me the writer finished a draft?**

Look for `span.outcome_evaluation_start`. In a Claude Managed Agents session with an Outcome (a beta feature in which a grader agent checks the writer agent's artifact against your rubric), this event arrives when the writer has finished a draft or a revision and the grader starts evaluating. The first one follows the initial draft, and later ones follow revisions, so a counter of completed grading passes tells them apart. In Python, inside a loop over the session's event stream, with `iters` set to 0 before the loop:

```python
if ev.type == "span.outcome_evaluation_start":
    print("writer · " + ("draft" if iters == 0 else f"revision {iters}"))
elif ev.type == "span.outcome_evaluation_end":
    iters += 1
```

The verdict comes later, on `span.outcome_evaluation_end`.